# Team Note: Where Claude Code Fits in Our Workflow

**What it is.** Claude Code is an agentic coding tool from Anthropic. It understands a codebase, edits files and runs commands, and it integrates with existing developer tools. Its purpose is to help developers finish their work faster.

**What "agentic" means.** The word refers to AI agents, which are software that interacts with an environment and performs actions toward a defined goal. Agents can be given help in reaching that goal in the form of tools, external services, or other AI agents. In Claude Code's case, the practical result is a tool that acts on a project.

**Nobody has to switch editors.** Our team is split across several setups, and Claude Code is available in each of them:

- Developers who live on the command line can use it in the terminal.
- Those who work in Visual Studio Code can use it there.
- Those who prefer JetBrains IDEs are covered as well.
- It is also offered in the Claude Desktop app and on the web.

**Documentation lookups.** Claude Code is able to search the web. If a task calls for documentation or for the latest API references, it can look them up, which spares the developer from finding the page and relaying its contents. This is useful for our integration work, where we often need to confirm how an outside API is currently called.

**Suggested first task.** Open Claude Code in the environment you already use, pick a small ticket that involves an external API, and ask Claude Code to check the current reference for that API before it edits any files.